**Which controls apply when a host supplies the connectors**

An administrator who sees claude.ai connectors, meaning MCP servers from claude.ai, handed to Claude Code by the machine hosting the session is looking at a cloud session. To find out what controls those connectors, check the organization's settings on claude.ai, then the allowlist and denylist settings that actually reach that session, and finally whether the host running it has a `managed-mcp.json`. URL entries in those lists are not guaranteed to match, because cloud hosts can change a connector's URL.